**Q: I'm new to administering Claude Code. In the Enterprise Admin Console's JSON I see `{ "serverUrl": "*" }` under `allowedMcpServers`. What does the star do, and what happens if I delete it?**

`allowedMcpServers` is the list of MCP servers that Claude Code may use, and `serverUrl` entries cover remote servers. The `*` allows every remote server that you haven't blocked.

To allow only some remote servers, replace `*` with their URLs and give each URL its own `serverUrl` entry. With the `*` entry gone, a remote server added by a developer, a project, or a plugin connects only if it's on the list. So before deleting the entry from the JSON on the **Claude Code** page, add the URLs your developers still need.